The `budget` of a Claude Managed Agents session paused at `budget_reached` can be updated in two ways to resume work. The first is a new value above the consumed list cost. It may be higher or lower than the old cap, and the amount is given in cents, so "500" is $5. The second removes the budget by setting the field to null in the update:

```json
{ "budget": null }
```

Either update resumes the paused work automatically once accepted.